**Handling a week of client appointments by asking**

Marisol runs a small physiotherapy practice and keeps every appointment in Google Calendar. Between patients she flips through the week to see who is coming, when she is free, and which supplier invitations still need a reply.

Claude's Google Calendar connector covers all of this. A connector links Claude to an outside service, and this one lets Claude answer questions about her meetings, their attendees, and her availability. Claude can also add, change, or delete events for her and respond to invitations.

One caution applies before she starts. In some settings, such as the **Auto** permission mode, Claude can change the calendar without asking her first. If Marisol wants to approve each change herself, she should check her approval settings beforehand, including selecting **Manual** for **Permission mode** if her message box has that setting.